Claude Opus support for on-demand compaction covers six versions on Claude Models on Google Cloud (Anthropic managed), Claude Models on Google Cloud (Google managed) and Microsoft Foundry (hosted on Anthropic): Claude Opus 5.6, Claude Opus 5.5, Claude Opus 5, Claude Opus 4.8, Claude Opus 4.7 and Claude Opus 4.6. With any of them, a Messages API request that includes the `compaction` parameter gets back a summary of the conversation rather than a reply. The feature has beta status on all three platforms.